**`/context all` in Claude Code**

`/context all` displays the per-file list of context usage when Claude Code is running in fullscreen mode:

```
/context all
```

It is a variant of `/context`, the command that gives a live breakdown of the session's context window by category along with optimization suggestions. Adding `all` is how you get from that view to the individual files, and fullscreen mode is the setting in which this applies.